**Connecting Neon to Claude means giving it full access to everything, correct?**

No, full access is one of two options. The Neon connector in the Claude marketplace connects with OAuth, and during the authorization step you choose either read-only or full access. The choice is yours and is made at that point in the connection process. Alongside the access setting, the listing gives a standing warning: "Always review and authorize actions before execution." That instruction is worth remembering because the connector's tool list includes `delete_branch` and `delete_project` as well as tools such as `describe_project` and `list_projects`.